**Monthly spend cap per person: which Claude Platform workspaces support that?**

Only one does, and it's the Claude Code workspace. Anthropic creates that workspace automatically when a member first signs in to Claude Code with a Claude Console account, and it is the only workspace with per-user monthly spend limits. Workspaces that you create yourself and the default workspace don't offer them.

Throughput has its own control. Claude Code usage is rate-limited separately, and admins can cap the share of the organization's limits that it takes under Rate limits in the Claude Console, at `platform.claude.com/spending/rate-limits`.